Does showing users a summary of Claude's reasoning raise the bill, and does hiding it lower the bill? In the Claude Messages API, the answer to both questions is no. A request costs the same with `"display": "summarized"` in its `thinking` object as without it. What a developer pays for is all of the reasoning Claude generated before answering, visible or hidden, and that reasoning is charged at the rate for output tokens.